**Q: Nightly job, Java: it pulls fresh OAuth tokens for our MCP servers. How does it tell Claude Managed Agents which stored credential to change?**

By credential ID. A vault is the Managed Agents container for MCP server credentials, and `credentials().create` returns an object for each credential you add to it. Keep that object's `id()`, because the beta call `client.beta().vaults().credentials().update` takes it as the first argument. The `CredentialUpdateParams` then names the vault and carries the new tokens in `auth`:

```java
client.beta().vaults().credentials().update(credential.id(),
    CredentialUpdateParams.builder()
        .vaultId(vault.id())
        .auth(BetaManagedAgentsMcpOAuthUpdateParams.builder()
            .accessToken("xoxp-new-...")
            .expiresAt(OffsetDateTime.parse("2026-05-15T00:00:00Z"))
            .refresh(BetaManagedAgentsMcpOAuthRefreshUpdateParams.builder()
                .refreshToken("xoxe-1-new-...")
                .build())
            .build())
        .build());
```

Here `credential` is what the create call returned, and `vault` is the vault that holds it. Your job therefore needs both IDs available when a token refresh happens.